A merged pull request from an outside author, a dependency that has been compromised, or a commit by any contributor can change what a Claude Managed Agents agent is told to do. The route is a GitHub repository mounted on the session: its skill content is loaded when the session starts, and nothing reviews it first. Commit access to such a repository is therefore part of your trust boundary. The content in question is the set of repository skills under `.claude/skills/`.